AWS Serverless, a plugin in the Claude plugin marketplace for building serverless applications on AWS, defaults to TypeScript and CDK. The defaults are not the only options. The plugin also supports Python, JavaScript, CloudFormation and SAM, and according to its listing a user switches to one of them by asking for it.